Claude Tag data sources in the Anthropic Terraform provider come in four singular and plural pairs. The API behind them is in beta for Claude Enterprise organizations only.

| Data source | Reads |
| --- | --- |
| `anthropic_beta_claude_tag_slack_channel` | One channel |
| `anthropic_beta_claude_tag_slack_channels` | The channels set up in a workspace |
| `anthropic_beta_claude_tag_slack_workspace` | One workspace |
| `anthropic_beta_claude_tag_slack_workspaces` | Your workspaces that are set up |
| `anthropic_beta_claude_tag_bundle` | One Bundle |
| `anthropic_beta_claude_tag_bundles` | Your organization's Bundles |
| `anthropic_beta_claude_tag_bundle_target` | One Bundle target |
| `anthropic_beta_claude_tag_bundle_targets` | A Bundle's targets |

A Bundle target attaches a Bundle to a channel or workspace.